Eight tools have their own nested attributes when a Managed Agents agent's toolset is read with Anthropic's Terraform provider. Two have names beginning with `web_`, namely `web_fetch` and `web_search`; the remaining six are `write`, `read`, `grep`, `glob`, `edit` and `bash`. The `anthropic_beta_agent` data source places them under the path `tools.agent_toolset_20260401.configs`.